"Agents that remember" is a workshop session at Code w/ Claude 2026. Its subject is persistent memory, meaning memory that an agent keeps after a session ends. The session's description starts from a specific problem: every time a session is closed, the agent loses everything it learned. Participants in the workshop address this by wiring persistent memory onto a Claude agent.